"How detailed should this be?" is a question Andre can't answer in words. His platform team praised one earlier spec, about bulk export, as exactly right, and he wants the new one at that level. He has tried instructions such as "thorough but not too long" and doesn't trust them.

With Claude Cowork he can show the standard instead of describing it. He puts the trusted document in the working folder, the folder on his machine that Cowork reads from, and names it in his prompt for the new PRD (product requirements document):

```
match the depth of PRD-bulk-export.docx
```

Pointing at an existing PRD hands Cowork his quality bar. Cowork matches the structure and depth of a document Andre already trusts, where otherwise it would have to guess at both. One PRD that he likes is enough for this purpose.